Part 1 of the `cold-start-interview` skill in Anthropic's Commercial Counsel plugin (`commercial-legal`, in anthropics/claude-for-legal) has Claude ask conversationally, one cluster of questions at a time. The "Who are you?" cluster covers company name, entity type, the size of the contracts team, and the GC (general counsel) or whoever the buck stops with. "What comes through the door?" covers rough contract volume, the mix of contract types, whether deals run on the company's paper, the other side's or both, whether negotiation is light, heavy or effectively clickthrough, and how long a typical deal takes from first draft to signed.